An investor relations coordinator has a contact sheet in which the same firm seems to appear twice, once in capitals and once with a trailing space. Some rows lack an entry that nearly every other row has, and a numeric column contains a few typed words. She wonders whether such subtle faults would be noticed.

Anthropic's clean-data-xls skill, from the financial-analysis plugin in anthropics/financial-services, names all three. Under duplicates, it tells Claude to look for exact-duplicate rows and also for near-duplicates, which are rows that differ only in case or whitespace. Under blanks, it looks for empty cells in otherwise-populated columns. Under mixed types, it looks for columns whose entries are not all of one kind, and its example is a column that is 98% numbers but has 3 text entries.